# Questions and Answers on the Claude for Manufacturing Config Profile

The config profile is the Markdown record of plant settings that the Claude for Manufacturing plugin's skills read by heading match.

**Which part carries the most risk?**
The profile gives that label to the `### Source clocks` table, calling it the highest-risk configuration in the plugin. Following `time-config.md`, it lists each data source on one row under the columns Source, Timezone, Zone-aware, Observed skew and Checked.

**Does a company with one plant need a site block?**
Yes. It gets a single block named `(default)`. That keeps every skill's read path identical, and adding a second site later leaves the reading of the first unchanged.

**What failure are site blocks meant to stop?**
They prevent one plant's shift boundary from being silently applied to another. A skill reading a site-scoped value is told to check the site block before falling back to the shared values. For a run spanning several sites, it should ask which site rather than settle on the default.

**Where can labor rate, burden rate and other commercial rates be kept?**
Only in an `MFG_*` environment variable or in the `## Plant rates` file and its private page. A file in a repo, a file copied between customers and the setup file a teammate may be shown are all ruled out. The setup file carries the same `### Commercial rates` lines with values stripped, showing each rate's state:

```markdown
- **Margin rules:** confirmed - on the rates page - given by Pat Doyle, 2026-10-02
```

**How are margin rules written?**
They take the JSON shape of `MFG_MARGIN_RULES`: a `default`, with `by_customer` and `by_job_type` overrides, each expressed as a fraction of price. A stated rule that does not fit is recorded as said and placed on the gaps list of open setup items, never forced into the shape.